A furniture maker tracks his wholesale prospects in an app that his outreach workflow in Claude does not mention, and he wants the two to work together. The outreach-composer skill in Anthropic's small-business plugin describes its named connectors as "the tested paths, not a wall." When an owner wants the flow to use a tool that is not connected or listed, the skill tells Claude to offer `build-connector`.

`build-connector` checks the connector directory first. Otherwise it connects through Zapier, and it never hand-builds against a raw API. Once the connection exists, the tool joins outreach-composer like any other optional connector and falls under the same approval gates. For the furniture maker, that means nothing is sent without his explicit yes for the specific batch, even with the new app connected.